An entry of `auth.issuers` describes one OpenID Connect issuer whose tokens a self-hosted Claude Managed Agents server accepts. The list has no default and is set only in the YAML settings file. Every entry carries `name`, `issuer_url` and `audiences`, plus `roles`, `default_role` or both. The `issuer_url` is written exactly as it appears in the `iss` claim of the issuer's tokens, and `audiences` holds the values that the `aud` claim can carry. The `name` is the issuer's label in log lines, and the server also records it as part of the creator of each resource.